When a GoHighLevel user asks Claude how much money came in over a stretch of time, a useful answer covers more than the sum. It also accounts for refunds and failed payments, names the largest customers, and shows where subscriptions stand. The Invoices & Payments for GoHighLevel plugin from MakeBox provides this overview through its `review-payments` skill.